**I run `claude remote-control` in `worktree` mode, and my removal script ran without asking me anything. Is that a bug? I assumed there was always a confirmation.**

That's expected. When `claude remote-control` cleans up a worktree that your `WorktreeCreate` hook built, Claude Code runs your `WorktreeRemove` hook with no prompt. It happens in two situations: a session that `claude remote-control` started in `worktree` mode ends without crashing, or `claude remote-control` itself shuts down while such sessions are still going.

Both situations carry the same condition. Claude Code must find no changed files, no untracked files, and no new commits in the worktree. Keep in mind that it looks for changes with git, so uncommitted work in a non-git directory is invisible to that check.